**Where a Claude Files API error records its code**

To find which documented error the Claude Files API raised, a client can read `error_code` inside the error's `details` object. That object has a different type for each code. With `file_expired` it is a `FileExpiredErrorDetails`, with `storage_quota_exceeded` a `StorageQuotaExceededErrorDetails`, and with `file_not_downloadable` a `FileNotDownloadableErrorDetails`.